Completing a line of code and carrying out a change across several files are different jobs. The first is what Copilot does: it autocompletes lines. The second calls for an agent, a tool that can read the files in a project, execute commands and apply multi-file edits. Anthropic's product for that second job is Claude Code, which is why a developer used to Copilot's suggestions will find it works differently.